# Exercise: valid or invalid chat list queries

These parameter sets all target the Compliance API chat list, `GET /v1/compliance/apps/chats`, which is available to Claude Enterprise organizations. A query with `user_ids[]` is user-filtered, and a query without it is organization-wide. Judge each set, then read the answer.

1. `limit=100` and nothing else.
*Valid.* The organization's chats come back by `created_at`, the default sort key, oldest first, with `id` settling ties. The response's `first_id`, `last_id` and `has_more` fields drive pagination, and sending `last_id` as `after_id` fetches newer chats.

2. `order_by=updated_at` with an `after_id` taken from query 1.
*Invalid.* That cursor was issued under `created_at`. Cursors are opaque and tied to their sort key, so the API answers with a 400 error.

3. `order_by=updated_at` with `created_at.gte`, organization-wide.
*Invalid.* Time bounds must match the sort key: `updated_at.*` with `order_by=updated_at`, and `created_at.*` with `order_by=created_at`.

4. `project_ids[]` or `before_id`, with no `user_ids[]`.
*Invalid.* Organization-wide queries offer neither the project filter nor backward pagination.

5. Two `user_ids[]` values, `project_ids[]` and `before_id`.
*Valid.* The user-filtered form takes between 1 and 10 IDs, looked up through List organization users, and supports both paging directions as well as the project filter.

6. One `user_ids[]` value with `order_by=updated_at`.
*Invalid.* User-filtered results always sort by `created_at`, and this request returns a 400 error.

7. One `user_ids[]` value with `updated_at.gte`.
*Deprecated.* Any `updated_at.*` bound combined with `user_ids[]` will be rejected with a 400 error after September 22, 2026. To follow particular users by update time, run the organization-wide `order_by=updated_at` walk and pick their chats out of its results. User filtering remains suited to exports ordered by `created_at`.